**Decision guide: checks and validation in an anthropic-sdk-java pull request**

The REVIEW.md file of the Anthropic SDK for Java (anthropics/anthropic-sdk-java) tells reviewers which findings to report as Important and which to skip. The questions below apply its rules on validation.

**Does the code repeat, on the client, validation that the API does?** Report it as Important.

**Does the code validate, reorder, default or drop part of a request the caller built?** Each of those four actions is Important.

**Does the diff add a runtime check where the code could go on without it?** Two kinds count: a check of an API response, including a model's tool input, and a type check of input that the caller's types cover, even in a language that doesn't enforce those types. Report either one unless it is:

1. a null check on an optional value;
2. a check on a value that decides a security or permission question;
3. a tool runner parsing a model's tool input into the tool's declared type;
4. a read into an error body that may not be an object, where the read would otherwise throw. The fields it reads still pass through as-is.

Three justifications do not save the check: a clearer error for a value that would fail anyway, more idiomatic code, and more robust code.

**Is such a check, or client-side validation, missing?** Don't report it, and don't suggest adding one as an idiom or for robustness. Only two exceptions apply: a value deciding a security or permission question, and an error-body read that would otherwise throw because the body may not be an object.

**Does the concern describe what an application can do to its own process, credentials or telemetry?** Leave it unreported.